**Reference sheet: tools of the Wix connector for Claude**

The Wix connector appears in the Claude marketplace on claude.com, where it can be added through an "Add to Claude" option. Its tagline offers to create a website or online store, get a domain, and manage everything on Wix. The listing names 12 tools, which are sorted here into four groups by their names.

| Group | Count | Tools |
|---|---|---|
| Documentation search | 5 | `SearchWixWDSDocumentation`, `SearchWixRESTDocumentation`, `SearchWixSDKDocumentation`, `SearchBuildAppsDocumentation`, `SearchWixHeadlessDocumentation` |
| Full-docs reading | 2 | `ReadFullDocsArticle`, `ReadFullDocsMethodSchema` |
| Sites | 3 | `ListWixSites`, `ManageWixSite`, `CallWixSiteAPI` |
| Other | 2 | `WixREADME`, `SupportAndFeedback` |

The search group is the largest. All five of its names begin with `Search` and end with `Documentation`, and the middle part differs: WixWDS, WixREST, WixSDK, BuildApps and WixHeadless. `SearchBuildAppsDocumentation` is the only one of the five without "Wix" in its name.

Both reading tools share the prefix `ReadFullDocs`, one ending in `Article` and the other in `MethodSchema`. Together with the search tools, they bring the documentation tools to seven of the 12.

Three names refer to Wix sites. `ListWixSites` uses the plural, while `ManageWixSite` and `CallWixSiteAPI` use the singular. The two remaining tools stand at the ends of the published list, which opens with `WixREADME` and closes with `SupportAndFeedback`.